An API at a fintech startup once went live before the database it relied on, and the lead engineer does not want a repeat. She looks at how the example deployment-orchestrator agent in the sample `enterprise-devops` Claude Code plugin describes rolling services out. The sample comes from the plugin-structure skill in Anthropic's plugin-dev plugin, and its third phase reads:

```markdown
3. **Execution Phase**
   - Deploy services in dependency order
   - Monitor health after each stage
   - Validate metrics and logs
   - Proceed to next stage on success
```

In this Execution phase the agent deploys services in dependency order, which addresses her problem directly. After each stage it monitors health and validates metrics and logs, and it moves on to the next stage on success. The dependencies themselves were identified earlier, in the Planning phase.